# Decision tree: a compaction trigger under Claude Haiku 5.5's 100,000-token price boundary

Compaction at a token threshold on the Messages API summarizes a conversation when its prompt reaches a trigger. The branches below use Anthropic's October 21, 2026 measurements on Claude Haiku 5.5: 45-request cached sessions, 10,000 tokens of filler per user turn, one-word assistant turns.

1. **Will conversations grow past 100,000 prompt tokens?** If so, keep compaction on. Running without it cost $0.729 USD per session, the highest of four settings, against $0.272 USD at the default trigger of 150,000.

2. **Do you want every request at the prices for prompts up to 100,000 tokens?** Then set the trigger below 100,000. A trigger of 90,000 brought the session down to $0.082 USD.

3. **How far below?** Leave headroom. The summary is written from a prompt that has already reached the trigger, and the summary is priced by that prompt's size, separately from the reply. In the test, that prompt plus 44 tokens overshot by up to 7,269 tokens, which put the largest prompt at 97,269. An overshoot of that size on a 95,000-token trigger would give 102,269 tokens, over the boundary.

4. **Is the minimum trigger of 50,000 worth using?** The extra saving was small: $0.075 USD per session. Per request, from the request after the first compaction through the last compaction, 50,000 cost $0.00166 USD and 90,000 cost $0.00181 USD, compared with $0.00605 USD at the default.

Filler text kept the summaries to 184 to 640 output tokens, and the overshoot was measured with 10,000-token turns, so check both against your own traffic.